Next year's sales forecast is done, and a planning analyst at a software company now needs expense lines that move with it. The 3-statement-model skill in the model-builder plugin of Anthropic's anthropics/financial-services repository answers with the "% of Net Revenue Method" in its formula reference. Each forecast line equals Net Revenue times that line's own percentage assumption:

```
Cost of Revenue (Forecast) = Net Revenue × Cost of Revenue % Assumption
S&M (Forecast)             = Net Revenue × S&M % Assumption
G&A (Forecast)             = Net Revenue × G&A % Assumption
R&D (Forecast)             = Net Revenue × R&D % Assumption
SBC (Forecast)             = Net Revenue × SBC % Assumption
```

The method covers five lines: Cost of Revenue, sales and marketing (S&M), general and administrative (G&A), research and development (R&D) and stock-based compensation (SBC). The base is Net Revenue, meaning Gross Revenue after returns, allowances and discounts. If the analyst forecasts Net Revenue of 50 million and assumes R&D at 18%, forecast R&D is 9 million.